A console tool that should begin printing output while Claude's response is still arriving needs a streamed request. The Anthropic C# SDK delivers such a response in chunks, each available for handling on arrival:

```csharp
using System;
using Anthropic;
using Anthropic.Models.Messages;

AnthropicClient client = new();

MessageCreateParams parameters = new()
{
    MaxTokens = 1024,
    Messages = [new UserMessageParam { Content = "Hello, Claude" }],
    Model = Model.ClaudeOpus5_6,
};

await foreach (var message in client.Messages.CreateStreaming(parameters))
{
    Console.WriteLine(message);
}
```

The loop is an `await foreach`, and the method producing the chunks is `client.Messages.CreateStreaming`.